A "was X, now Y" line in a social post about a Shopify product needs specific data behind it. The variant must have a `compare_at_price` value, and that value must exceed its `price`; otherwise the claim is not allowed. No other field counts as support, and working out a discount percentage that Shopify did not imply is also forbidden. These limits on Claude come from the price and claim rules in social-content-engine, a skill in Anthropic's small-business plugin.